# Sequence: what `expansion-update` does before it asks for any changes

In the employment-legal plugin of Anthropic's claude-for-legal repository, the `expansion-update` skill refreshes the tracker file for an international expansion project. Its instructions set a fixed order for the opening of a session.

**First, the configuration.** Claude is told to load the plugin's configuration from `~/.claude/plugins/config/claude-for-legal/employment-legal/CLAUDE.md`.

**Second, the tracker file.** Claude identifies the country's tracker, a YAML file in the same directory:

```
~/.claude/plugins/config/claude-for-legal/employment-legal/expansion-[slug].yaml
```

**If that file is missing, a redirect.** The prescribed reply says that no tracker was found and points to the skill that starts one: "No expansion tracker found for [country]. Run `/employment-legal:expansion-kickoff [country]` to start one."

**Third, the current state.** When the file exists, Claude reads it and shows a summary in this layout:

```
[Country] Expansion — last updated [date]
Open: [N] | In progress: [N] | Done: [N] | Blocked: [N]

Next priorities (open items with earliest due dates or highest-dependency):
  [item] — owner: [owner]
  [item] — owner: [owner]
  [item] — owner: [owner]
```

The summary carries the last-updated date, four status counts and the next priorities with their owners. Only open items are listed as priorities, picked by earliest due date or highest dependency.

**A prerequisite outside the numbered steps.** The skill also says to load the `international-expansion` reference skill before doing substantive work. That reference skill is where the plugin keeps the detailed schema for trackers, the rules for item status and the logic for dependencies between items.